Parameter sweeps, which repeat an analysis over a range of settings, and ML (machine learning) modeling are jobs that can be dispatched to SLURM, the cluster job scheduler, or to a remote GPU. Anthropic lists this dispatch among the analysis use cases of Claude Science. In the Claude Science product guide, the entry reads "Parameter sweeps and ML modeling dispatched to SLURM or remote GPU."